Reaching Claude chats, files, and activity events across all organizations linked to a parent calls for a key with wider scope than a single organization. If the Claude Enterprise parent is enrolled in Centralized Management, a parent Owner goes to admin.claude.com > API keys and creates a Compliance API key covering every linked organization. A parent Owner turns the API on at that same location.